A wait of roughly two minutes on the first message in Claude Desktop on 3P can come from a git server that never responds while Claude Code tries to clone the marketplace of a plugin that managed settings install. Whenever the clone fails, the session goes on minus the plugin's hooks, with no notice to the user. Hooks that can't depend on the clone, or that must be out of users' reach, should be written under the `hooks` key of the Claude Code managed settings. To shorten the wait itself, set `CLAUDE_CODE_SYNC_PLUGIN_INSTALL_TIMEOUT_MS`.